**Claude Code shows "Trusted devices now required — run /remote-control to start a new session". After fixing it, can I just refresh the browser tab I already had open?**

You need to open the new session instead, because it has a different URL. Go to the Claude Code prompt in your terminal and run:

```text
/remote-control
```

This starts a new Remote Control session, the connection that lets claude.ai/code or the Claude mobile app reach Claude Code on your machine. Open that session from your phone or browser, and expect that the conversation's earlier messages might not show there. If you set `DISABLE_TELEMETRY` or `DO_NOT_TRACK`, check the Remote Control requirement for those variables before starting the new session.